A sales team finishes a call, and a Claude-based tool delivers a summary. Nobody on the team wrote the instructions behind it. The developer wrote them all, and the team has no way to extend or alter them. Claude Platform classifies offerings by what end customers such as this team can do, labeling each one promptable or non-promptable. Holding a meeting and receiving its summary under developer-only instructions describes the typical meeting recap, which is non-promptable because of limited instructions.